**Code review: a label reader built on the Claude API Python SDK**

The draft below was meant to follow the Claude Cookbook's vision-with-tools recipe. In it, `message_list` holds a user message containing a nutrition label image and a prompt.

```python
from anthropic import Anthropic

client = Anthropic()
MODEL_NAME = "claude-opus-5-5"

nutrition_tool = {
    "name": "print_nutrition_info",
    "input_schema": {"type": "object", "properties": {"calories": {"type": "integer"}}},
}

response = client.messages.create(
    model=MODEL_NAME, max_tokens=4096, messages=message_list
)
print(response.content[-1].input)
```

**Setup.** The client and model lines match the recipe. The recipe additionally installs its libraries with `%pip install anthropic IPython`, imports `base64` for encoding the image, and imports `Image` from `IPython.display`.

**Tool definition.** A custom tool in the recipe has `name`, `description` and `input_schema`, and this one lacks `description`. Each entry in `properties` should pair its `type` with a `description`, and the schema should carry a `required` list naming the fields.

**Request.** The tool is defined but never sent. It belongs in the `tools` list of the call that delivers the image:

```python
response = client.messages.create(
    model=MODEL_NAME, max_tokens=4096, messages=message_list, tools=[nutrition_tool]
)
```

**Response handling.** The draft assumes that the last content block is a tool call. The recipe first confirms `response.stop_reason == "tool_use"`, then searches for the `tool_use` block, the one representing Claude's tool call:

```python
block = next(
    (b for b in response.content if b.type == "tool_use"), response.content[-1]
)
```

After verifying `block.type == "tool_use"`, it takes the tool's name from `.name` and the extracted values from `.input`. An `else` branch that reports when no tool was called should be added too.